**The job ID as input for another tool**

A job ID in the `content` of a running result (`status: "running"`, async tools on the Claude Messages API) gives Claude the value it needs for any other tool of the application that accepts one. A tool that cancels background work is an example. When such a tool is on offer, include the ID in the running result:

```json
{ "type": "tool_result", "tool_use_id": "toolu_01", "status": "running", "content": "The import is still running. Job ID: job_18." }
```